An orthopedic surgeon will lead one site in a trial of a new implant. He asks how quickly he must tell anyone if the implant harms a patient in a way nobody foresaw, and whom he must tell.

The FDA-Clinical-Protocol-Template.md file in the clinical-trial-protocol skill, part of Anthropic's anthropics/healthcare repository, has example text for device protocols in section 8.3.6. The study investigator completes an Unanticipated Adverse Device Effect Form and submits it to two recipients: the study sponsor and the reviewing Institutional Review Board (IRB). It goes out as soon as possible, "but in no event later than 10 working days after the investigator first learns of the effect." The clock therefore starts on the day the surgeon learns of the effect. The deadline matches 21 CFR 812.150(a)(1), which the template quotes. The wording is example text, provided as a guide to customize as needed.